An infrastructure engineer at a patent-drafting tool likes to change one setting at a time. He starts by connecting a customer's storage bucket to a Claude Platform workspace, planning to adjust the review setting afterward. Anthropic refuses the first step.

On a platform that offers Enterprise Frontier Safeguards (EFS), Anthropic refuses to attach a bucket or key to a workspace while Anthropic Human Review is still on. His sequence runs straight into that rule.

The fix is to combine the two changes. With the Admin API, send one request that sets both storage fields, so that it attaches the bucket and turns off Human Review together.

Turning off Human Review has conditions of its own: the Compliance API must be on, and the workspace can't be the Default Workspace.